**I've made a Bedrock application inference profile per team. How does Claude apps gateway know about them, and can I name the models anything, like `platform-main`?**

Add one entry per team and model under `models` in `gateway.yaml`, pointing `upstream_model.bedrock` at that team's profile ARN:

```yaml
models:
  - id: platform-claude-opus-4-8
    upstream_model:
      bedrock: arn:aws:bedrock:us-east-1:123456789012:application-inference-profile/abc123
  - id: data-claude-opus-4-8
    upstream_model:
      bedrock: arn:aws:bedrock:us-east-1:123456789012:application-inference-profile/def456
```

Avoid a name like `platform-main`. Each id should contain the id of the model it serves, here `claude-opus-4-8`, so that the gateway's spend meter can price the requests. A team prefix followed by the model id, as shown, does that. Afterward, pin each identity provider group to its team's ids under `managed.policies`.